Keeping inference in the US on Claude Models on Google Cloud (Anthropic managed) costs 1.1 times the price, matching the multiplier that the Claude API applies. Changing `ANTHROPIC_GOOGLE_CLOUD_LOCATION` is not the way to get it, as that value should remain `global`. Instead, every request that needs US-only inference includes this field:

```json
"inference_geo": "us"
```